Every reading passage that Elena gets from her AI tool seems written for an imaginary average class. Her requests are one line long, because she assumed that details about her room would only clutter them.

Claude Academy's "AI Fluency for K-12 Educators" course teaches the opposite. Description, its term for communicating what is wanted so a model can act on it, is effective when it provides specific context. The more teachers share about themselves, their students' needs and their teaching habits, the better.

Elena can cover all three in a few sentences. About herself: she teaches fourth grade social studies. About her students' needs: many read below grade level and need key vocabulary defined in context. About her habits: she reads passages aloud first and follows with partner discussion. That context goes in up front, alongside the request itself.